`tool_addition` and `tool_removal` are how the Claude API supports changing tools in the middle of a conversation. A related capability, defining a tool inside a message, is in beta under the name `inline-tools-2026-09-15`. These are relevant on preserved-thinking models such as Claude Mythos 5.2 and Opus 5.5+, because the set of `tools` is recorded in the `signature` of every `thinking` block and must match when the transcript is sent back.